**Predicting the mode of a session dispatched from the shell**

To work out which permission mode a freshly dispatched Claude Code background session will have, ask which mode a new `claude` session would start in for the same directory. That answer holds unless the session came from an agent view opened with dispatch defaults, for example:

```bash
claude agents --permission-mode plan
```

The rule covers two routes: dispatching from agent view (a research preview) when you started it in a shell with `claude agents`, and launching a session with `claude --bg`.